**Locating a break versus counting dropped thinking blocks**

Two questions come up when testing preserved thinking, the check on Claude models such as Claude Haiku 5.5 that binds each thinking block to its earlier conversation. "Is anything broken, and where" can be settled with a token-counting pass in `error` mode. "How many blocks were dropped" needs a per-block list, which a `drop_block` replay against `/v1/messages` reports in `input_transformations`. The free pass stops at the first question because the Claude API's `/v1/messages/count_tokens` endpoint does not return that array.